Key outages in Claude API organization webhooks (beta) are periods when Anthropic can't use the default workspace's customer-managed encryption key. Events it can't deliver during that time are dropped and not sent later. The affected endpoints stay enabled, and deliveries resume once the key is usable, at which point you catch up on missed events by checking the resources behind them. Deleting the key in your key management service (KMS) is different: the delivery and request failures become permanent, and you can't create another endpoint.